**Q: I resumed an old session in self-hosted Claude Managed Agents (Docker Compose). The repo is there, but the agent's scratch notes and generated files are missing. What happened?**

That matches a session whose `/workspace` volume was removed. On Docker Compose, a session that continues without its volume gets new clones of its Git repositories and none of its other files. The repository you see is a fresh clone, which explains why it's present while the notes are gone.

One cause is idle time: the stack removes the volume 7 days after the last turn when a session is idle with no tool call waiting. For work that you want to keep, have the agent upload the files or run `git push` while the volume still exists.